One tool is all that comes with the Claude marketplace plugin that offers shopping reward links and reward rates for partner online stores. Anyone who adds that plugin, Paybooc, to Claude gets exactly this one tool. Its identifier, written in lowercase with underscores between the words, is `paybooc_search_shopping_cashback`.